# Four arrivals at a recipe app

A recipe app offers Sign in with Claude, a Beta Service that can change, and requests the scopes `openid email`. Each person below arrives with a validated ID token, the signed JWT that carries claims about them.

**Priya signed in with Claude last month.** Her token has the same `sub` claim as before, since `sub` is constant for one person in one OAuth app. The app finds her account by `sub`, not by email, and starts its own session. Her `sub` in the team's test app is a different value.

The other three have a `sub` that the app hasn't seen. To avoid creating duplicates, it searches for an account with the same email address, which is possible only with the `email` scope.

**Tomás has no account with his address.** The app presents its privacy policy and its own terms first. It then creates the account, saves the `sub` there and starts a session.

**Wen has an older account, and `email_verified` is `true`.** The app uses that account without asking Wen to log in to it, and records the `sub` on it.

**Omar has an older account, and `email_verified` is absent.** The claim has only those two states, `true` or absent. Omar must log in to the matching account once to prove ownership, even if his browser is already logged in to it. Should he log in to a different account, the app doesn't link it.

In none of these cases does the app attach a `sub` to an account merely because the browser is logged in to it.